**Forum reply: "I only changed the model ID and now my agent gets a 400"**

> My agent ran fine on Claude Sonnet 5 through the Claude API. This is the request fragment after the swap:
>
> ```json
> "model": "claude-sonnet-5-5",
> "thinking": {"type": "disabled"},
> "tool_choice": {"type": "any"}
> ```
> It also uses `computer_20251124`, and Claude Opus 4.8 is my advisor.

Your setup touches four of the five areas in which Claude Sonnet 5 code could break when Claude Sonnet 5.5 launched on September 28, 2026.

First, the `tool_choice` line explains a 400 by itself. Forced tool use, meaning `tool_choice` of type `any` or `tool`, returned a 400 error on Claude Sonnet 5.5, so neither type can stay in the request.

Second, `computer_20251124` is the earlier computer use tool. Claude Sonnet 5.5 did not accept it on the Claude API, where you are running, or on Claude Models on Google Cloud (Google managed).

Third, the thinking setting needs a new value. Claude Sonnet 5.5 turned off up-front thinking through `between_tools` instead of `disabled`, and this worked at `high` effort or below, so check your effort level too:

```json
"thinking": {"type": "between_tools"}
```

Fourth, your advisor has to change. With Claude Sonnet 5.5, the advisor tool rejected three models as advisors: Claude Opus 4.8, Claude Opus 4.7, and Claude Sonnet 5. Reusing your old main model in that role is therefore ruled out as well.

The fifth area isn't visible in your fragment. On Claude Sonnet 5.5, thinking blocks were tied to the model and the conversation, so review any code that stores them and sends them back.